A contractor automating invoice entry in an old desktop accounting program has to recognize the moment a Claude Messages API response asks for a keystroke. The block to look for is `ComputerKeyToolUseBlock`, which has six fields. Its `type` is `"tool_use"`, its `name` is `"key"` and its `toolset_name` is `"computer"`. The `id` is a string matching `^[a-zA-Z0-9_-]+$`. The `caller` is a `ToolUseCaller`, which says whether the model invoked the call directly or a server tool did so on its behalf. The `input` is a `ComputerKeyInput`, holding the key to press.

```json
{
  "type": "tool_use",
  "id": "key_call_1",
  "caller": {"type": "direct"},
  "input": {"text": "ctrl+s"},
  "name": "key",
  "toolset_name": "computer"
}
```

He routes on `toolset_name` and `name` together, then passes `input` to his keyboard code.